**How installing many skills can keep one from triggering**

A plugin skill with a well-worded description can still go unused in Claude Code if the words that match a user's request get cut off. Such cuts happen with a large number of installed skills: their descriptions are trimmed, and the matching keywords may be among the text that is lost. The limit responsible is the character budget of the skill listing, which Claude Code shortens descriptions to fit.